**C# SDK: I went looking for builder methods like Java's to set up async tools and found none in our samples. What's the syntax?**

Object initializers. Async tools on the Claude Messages API let you answer a slow tool call with a running result and send the outcome later, and in C# each piece is a property set between braces. Raise the retries on the client:

```csharp
AnthropicClient client = new() { MaxRetries = 10 };
```

Add the required wait tool, here with a longest wait of 600 seconds, to your `List<ToolUnion>`:

```csharp
new WaitTool20261101 { MaxWaitSeconds = 600 }
```

On the `ToolResultBlockParam` that answers the slow call, include `Status = ToolResultBlockParamStatus.Running`. One limit applies to that block: `status` and `is_error` can't appear on it together, so build it yourself if a helper would set `is_error`.